**Should a cost-cutting team look up the model lineup instead of down?**

Often it should. Moving to a higher Claude tier while turning effort down can reduce spending and raise the eval score together, since the more capable model tends to finish the same task with fewer tokens. How many fewer is not fixed; only the direction was measured. The evidence also has limits: list prices, ordinary-sized tasks and particular benchmarks. Test the idea on your app's eval instead of assuming it. The pattern is known as "stronger model at lower effort."